**Questions and answers on the Claude Managed Agents × CopilotKit finance assistant**

*What is it?* It is a chat app in `managed-agents/copilot-kit-ag-ui` of the anthropics/claude-quickstarts repository, where a Claude Managed Agent serves as a personal finance assistant. CopilotKit draws the chat, Anthropic runs the agent loop and its container, and answers stream token by token.

*How does it present numbers?* The agent places interactive charts directly in the conversation. These include budget breakdowns, scenario comparisons, payoff timelines and growth projections.

*What is the quickest setup?* From the quickstart's directory, run:

```sh
claude "walk me through setting up this demo"
```

Claude Code then follows the project's CLAUDE.md and guides the user from prerequisites through provisioning to the first conversation.

*Does the data retention setting matter?* Yes. `claude-fable-5` is not available under zero data retention, so the organization must have 30-day data retention.

*Can the agent use the web?* It can search but not fetch. `web_search` is on for current rates and limits. `web_fetch` is disabled because it has no domain allowlist and because, according to the README, fetching arbitrary URLs is the classic way injected instructions reach the model.

*Why can a reply take a long time?* The agent runs bash and web searches in its workspace while the reply streams over SSE (server-sent events), so a turn can run for minutes, up to the server's cap of 5 minutes. Serverless deployments need a higher max duration for the function. A platform that buffers responses or limits requests to a few seconds is suitable for the frontend only, not the runtime.